How one team prepares a privacy impact assessment (PIA) comes down to a few recorded items in Anthropic's privacy-legal plugin: what requires a PIA (new data collection or a new vendor, for instance), how long and detailed it usually is, and who approves it. The format, plus the headings and rough content of each part, comes from the seed PIA that the team provides as a reference. The plugin's practice profile template, in the claude-for-legal repository, stores these items under "PIA house style".